**A tool request with no verdict attached**

A property-management firm's agent can book contractors through a tool that Hana wrote. Most requests say whether the booking is permitted, but one arrives with no decision on it. A colleague suggests treating silence as approval.

That shortcut is wrong for Managed Agents on Amazon Bedrock (beta Claude API). The session stream announces a call to a custom tool, meaning one the client executes, with a `BetaManagedAgentsAgentCustomToolUseEvent`. When its `evaluated_permission` field is absent, no decision is shown and the server may have refused the call.

Hana's client should park the request under its event id and keep reading the stream. It runs the booking only once a `session.status_idle` event, which signals that the agent has paused for input, lists that id in `stop_reason.event_ids`. The wait can be long or may never end, so a timeout must not trigger the booking.